Kenji sells vintage fountain pens on Etsy to buyers in several countries. A customer has just left kind words in Spanish, and Kenji wants to thank her publicly in her language while still sounding like himself.

The reply-to-reviews skill, part of the Review Replies for Etsy plugin in the Claude marketplace, is described as drafting public replies to Etsy reviews in the seller's voice and the buyer's language. Both halves matter for Kenji: the tone is meant to be his, and the language is meant to be the customer's. The skill is intended for when a seller wants to answer, respond to or thank for reviews, or asks for a reply to a pasted review. So Kenji can copy the Spanish review into Claude, ask for a reply, and get a public draft from reply-to-reviews.